`tunnel.tokenVersion` accepts any new value when you need the pods of a Helm-installed Claude Enterprise MCP tunnel to restart after a secrets tool has written a replacement connect token. Before changing it, have the tool write the new token and confirm that the existing Secret holds it. The leaked token must never be written back. Apply the change, then wait until no old pod is left and each new pod is Ready, meaning connected to Anthropic.